**Worked example: recovering from `registration_pending`**

A team uploads a new build with Create a version in the Claude Platform Plugins API. The plugin is not pinned (setting `served_version_id` is what pins it). The server answers `503` with `error_code: "registration_pending"`.

**Reading the error.** The files are stored, as the version in `details.plugin_version_id`. The unfinished part is registering that version's skills with claude.ai, the step that lets members use them. Only uploads to an unpinned plugin can return this error.

**Second upload.** The team waits for the `retry-after` time, if that header is present, and sends the same request again. It does so even though this first response carries `x-should-retry: false` and the version's content scan is still `processing`. The resend reruns registration and also stores another identical version, normally served at once, so members can lose the plugin. Had the error come from Create a plugin, the team would upload the files as a version of `details.plugin_id`, since repeating the create returns `409 plugin_name_taken`.

**Possible outcomes.**
* Success: continue with the version in the new response.
* `registration_pending` again with `x-should-retry: true`: wait for `retry-after` and upload again, up to a limit the team picks, because every upload adds a version.
* `registration_pending` again with `x-should-retry: false`: stop and give support the `request_id`.

**Fallback.** After stopping, the team can set `served_version_id` to an earlier version that worked. The server registers that version's skills again, and the plugin becomes pinned irreversibly.

**Afterward.** No field reports whether registration completed. If members later cannot use the now-pinned plugin's skills, and its scan and installation settings are ruled out, the team uploads the files as a new version and sets `served_version_id` to it.